**When Anthropic may use a Claude conversation for safety work**

Enforcing policies, detecting harmful content, advancing safety research and improving internal trust and safety models are all uses that Anthropic may still make of certain conversations, alongside the privacy protections it describes for consumer users. This applies to Claude Free, Claude Pro, Claude Max, and Claude Code sessions under those accounts. The condition that opens a conversation to these uses is a flag from Anthropic's safety classifiers.